Editing an agent does not change what its scheduled runs do. In Claude Managed Agents (beta), a scheduled deployment stays on the single agent version it holds, so new sessions from the cron schedule ignore later edits. To make them use the newest version, update the deployment and resend the ID of the agent it already uses. That ID goes in `agent`, spelled `Agent` in C# and Go. A Python example:

```python
client.beta.deployments.update(deployment.id, agent="agent_01ghi789")
```